# Four edge cases when filling in a Claude API user profile

User profiles are the per-customer records on Claude Platform that let Anthropic tell your end customers' traffic apart. Each case below describes a situation that comes up while building the body of `POST /v1/user_profiles`.

**An empty request body.** A customer uses your chat product and you have nothing else to record. Sending no fields is valid, and `access_type` becomes `application` by default. The one field that can be mandatory is `access_type`: a company that buys API access from you, for instance through your gateway, needs `passthrough` sent explicitly.

**A column full of "unknown."** Your customer table stores that string for missing data. Filter it out before sending. The fields of `external_user_details` (`entity_type`, `country`, `reference_id`, `onboarded_at`, `account_status`, `name_hash` and `email_hash`) can be given a new value later, but a value can't be cleared once set. An unknown value should be absent.

**Two services, two hashing habits.** One service lowercases an email address before hashing it and the other doesn't. Both send `email_hash`, which is how an address reaches a profile, since the address itself has no field. The same address now produces two different values, and Anthropic can't see that the profiles share it. The function is your choice, for `name_hash` as well, but all profiles need the same one, with case and whitespace handled alike.

**Copying free-form notes into `metadata`.** The request accepts `name` and `metadata` alongside `access_type` and `external_user_details`. Whatever you put there, exclude protected health information (PHI): the user profiles API isn't a HIPAA-eligible service, and the rule covers the whole profile.